All Claude traffic at a fleet-maintenance software company goes through an AWS SDK, and its requests use an application inference profile. A trucking client is now getting its own Amazon Bedrock project so that its retained prompts and responses land in customer-controlled storage. The backend team hopes to add one parameter and keep the rest.

Two changes are needed for Enterprise Frontier Safeguards (EFS), the feature behind that setup. First, in an AWS SDK the end customer's project ID is passed as `projectIdentifier`. Second, a request that names an end customer's project can't use an application inference profile, so the team has to drop it from this client's requests. The calls also go to the `bedrock-runtime` endpoint in the project's Region and include the user profile linked to the project, which is the record that identifies the end customer to Anthropic.